# Following one request through an MCP tunnel managed by Argo CD

A tool call from Claude through a Claude Enterprise MCP tunnel can fail at three points, and you examine them in sequence. An Argo CD deployment uses the Helm instructions wherever Argo CD has none of its own, as does `kubectl apply`, Kustomize included. Unless a step says otherwise, those commands expect `values.yaml` and the name `mcp-tunnel`. On a research preview tunnel, the steps require release 3.0.0 or later.

**First point: tunnel client to Anthropic.** Confirm that each pod is Ready before looking further.

**Second point: TLS handshake between Anthropic and the proxy.** Read the proxy's recent log:

```bash
kubectl -n mcp-tunnel logs -l app.kubernetes.io/component=gateway -c mcp-proxy --prefix --tail=-1 --since=15m
```

Two messages belong here: `tls handshake failed` and `refused inner TLS handshake`.

**Third point: proxy routing to your MCP server.** The proxy logs either a proxy error or `request completed`. Proxy errors include the cases of `421` and redirects. A `request completed` line reports your server's response in `status`:

| `status` | Reading |
|---|---|
| `200` or `202` at the time of the request | The tunnel works. |
| `401` before the member signs in | Expected. |
| `404` | The connector URL's path may be wrong. |

For a test tool call, a status other than `200`, `202`, or that pre-sign-in `401` is the signal to start this trace, and so is a missing line.

Suppose the pods are Ready, neither handshake message appears, and the proxy logs `request completed` with `404`. The failure sits at the third point, and the path in the connector URL is worth checking. If neither the tunnel client's log nor the proxy's log mentions the request, turn to the organization, certificate, and route checks.